# Glossary of ASM Keys: Containers, Plate and qPCR Fields, Cube Parts

These keys of the Allotrope Simple Model (ASM), a JSON standard for instrument data, appear in the schema overview of the instrument-data-to-allotrope skill in Anthropic's bio-research plugin.

## Containers

- **`<technique>-aggregate-document`** is the key under which a file's data sits. It contains a `device-system-document` and a `<technique>-document`.
- **`<technique>-document`** is an array whose entries each hold a `measurement-aggregate-document`.
- **`measurement-document`** is the array found inside each `measurement-aggregate-document`.

## Plate reader fields

The schema is `plate-reader/REC/2024/06/plate-reader.schema.json`. Its key fields are **`absorbance`**, **`fluorescence`**, **`luminescence`**, **`plate-identifier`** and **`well-location`**, the last given as A1-H12.

## qPCR fields

For qPCR the schema is `pcr/REC/2024/06/pcr.schema.json`. Four key fields are listed: **`cycle-threshold-result`**, **`amplification-efficiency`**, **`melt-curve-datum`** and **`target-DNA-description`**.

## Data cube parts

A data cube is the ASM pattern for multi-dimensional array data.

- **`cube-structure`** is the object that declares the cube's `dimensions` and `measures`.
- **`@componentDatatype`** states the data type of a declared dimension or measure, such as "double".
- **`concept`** names what the dimension or measure represents, such as "elapsed time" or "absorbance".
- **`data`** is the object holding the value arrays, again under `dimensions` and `measures`, matching the declarations.

A single declaration and its values look like this:

```json
"measures": [{"@componentDatatype": "double", "concept": "absorbance"}]
```

```json
"measures": [[0.1, 0.2, 0.3, 0.4, 0.5]]
```

The first line belongs in `cube-structure` and the second in `data`.